Writing something only in the printed teacher plan does not satisfy the requirements for handing over differentiated lesson materials. Three items must be said in chat, at the end of the delivering message and in this sequence: first the statement about learner variability, then next steps specific to the lesson, and last a question about whether the teacher is satisfied. Anthropic's `k12-lesson-differentiation` skill lays out this sequence in Step 5c, which it calls the close.